Lena is reviewing a teammate's build file for a video bot. It adds only the project's top `include` folder to the header search path, and the teammate asks why she wants a second, deeper folder listed as well.

Her reason comes from the Zoom plugin's `video-sdk/linux` skill in Anthropic's knowledge-work-plugins repository. When building against the Zoom Video SDK for Linux with CMake, the skill marks it critical to put both `include` and `include/zoom_video_sdk` in `include_directories`. The SDK's headers are nested, and they use relative includes for `helpers/`, the folder of feature-specific interfaces inside `include/zoom_video_sdk`. The second path is there for those includes.

```cmake
include_directories(
    ${CMAKE_SOURCE_DIR}/include
    ${CMAKE_SOURCE_DIR}/include/zoom_video_sdk  # For helpers/ relative includes
    ${GLIB_INCLUDE_DIRS}
)
```

The third entry supplies the GLib headers, which the skill's template finds through PkgConfig.